Per-round selection scores are the scores that pick a winner in each round of an eval-driven cost-reduction search for a Claude-powered app. They make a poor final result. Three sequential selections, each made on the data that chose it, overstate the combined win. The number to report instead comes from the final joint confirm, the pre-registered Step 5 run of the complete model, prompt and effort configuration.